A litigant in India can now grasp their own case without relying entirely on a lawyer or paid intermediary, and for the first time, according to Adalat AI's CEO Utkarsh Saxena. His illustration was a court order running 15 pages in English, reduced to three clear Kannada or Hindi paragraphs on the decision, the litigant's next steps and the next hearing date. The summaries come from Claude in the WhatsApp helpline of Adalat AI, a nonprofit that picked Claude Sonnet 4.5 and Haiku 4.5.